"Error: File not found" is an example of the message an application returns when Claude, using the Claude API's text editor tool (`str_replace_based_edit_tool`), tries to view or modify a file that doesn't exist. The application runs the tool's commands itself, so it detects the missing file and answers with a `tool_result` block flagged as an error, inside a `user` message.

```json
{
  "role": "user",
  "content": [
    {
      "type": "tool_result",
      "tool_use_id": "toolu_01A09q90qw90lq917835lq9",
      "content": "Error: File not found",
      "is_error": true
    }
  ]
}
```